A backend engineer at a small logistics firm keeps switching between her AI assistant and a browser tab. Whenever an error message puzzles her, she searches a familiar programming question-and-answer site by hand and pastes what she finds back into the chat. She wonders whether her assistant could reach that knowledge itself.

The Claude marketplace lists a plugin made for this: Stack Overflow. Its listing states that it "Enables AI tools and agents to access trusted developer knowledge from Stack Overflow," and its tagline reads "Access Stack Overflow's trusted content." The word "trusted" is the listing's own description of that content.

To get it, she opens the plugin's page at claude.com/marketplace/plugins/stack-overflow and selects the "Add to Claude" link, which opens in a new tab. The plugin is meant for AI tools and agents, so the knowledge becomes something they can access.